**Q: We're building a test suite for header validation in our MCP server. What are all the ways validation can fail?**

SEP-2243 (created 2026-02-04), which mirrors JSON-RPC fields into HTTP headers for MCP's Streamable HTTP transport, lists four failure conditions:

1. A required standard header, such as `Mcp-Method` or `Mcp-Name`, is missing.
2. A header value does not match the value in the request body.
3. A Base64-encoded value cannot be decoded.
4. A header value contains invalid characters.

For each of them, the server rejects the request with HTTP `400 Bad Request` and JSON-RPC error code `-32001` (`HeaderMismatch`). Before finalizing the tests, compare them with the current MCP specification: SEP-2243 is Final and records the design as accepted, without later changes.